Older turns of a local session age out under the organization's retention period, and the Compliance API's Retrieve local session messages endpoint does not return them. When a session straddles the retention boundary, the transcript replaces all of the pre-boundary turns with one placeholder whose `content` is empty. You can recognize it by `provenance.type` set to `content_unavailable` together with the reason `retention_elapsed`.